Every message failing in Claude Desktop on 3P behind an LLM gateway can mean that the gateway is refusing the headers and fields of MCP tool search with a status such as HTTP 403. A session recovers on its own only from a 400 or 422, after which it repeats the request with tool search left out. For all other statuses the failures continue. The fix has two steps: set `toolSearchEnabled` to `false`, then have users quit Claude Desktop and open it again.